**Session events and the idle signal**

Events are the messages exchanged between an application and an agent in Claude Managed Agents (beta). The platform streams them, so the application receives real-time updates as the agent works. One of them, `session.status_idle`, is emitted when the agent has nothing more to do. This Python SDK loop, where `stream` was opened with `client.beta.sessions.events.stream(session.id)`, reports tool use and stops on idle:

```python
for event in stream:
    match event.type:
        case "agent.tool_use":
            print(f"\n[Using tool: {event.name}]")
        case "session.status_idle":
            print("\n\nAgent finished.")
            break
```